Archive Federation Rule, one of the Federation endpoints in the Claude API's beta organization reference, archives a single federation rule. The method is POST, and the path is the rule's path followed by `/archive`:

```
POST /v1/organizations/federation_rules/{federation_rule_id}/archive
```

Here `{federation_rule_id}` stands for the rule's ID. The endpoint requires an OAuth access token with the `org:admin` scope and does not accept Admin API keys.